# When waiting helps and when it doesn't

Some states in Anthropic's Verification Portal clear with time, and others stay until an admin acts. The difference matters to anyone linking an AWS account, a Google Cloud project or an Azure subscription.

Time helps right after the cloud setup. A cloud can take about a minute to apply it, so "Couldn't verify access" during linking calls for a one-minute pause and then **Try again**. If verification fails again, move on to the likely causes that the portal lists under the message, and turn to cloud-specific checks only when none fits. **Back to instructions** brings the setup up again.

Time also helps after linking. Anthropic shares your existing user profiles with the newly linked account, and the **Linked accounts** page shows **In progress** until that finishes. **Taking longer than expected** means that the sharing has stalled, although the account is linked. If that status stays, contact your account team or Anthropic support.

One status has "waiting" in its name but needs a click. An account marked **Waiting for verification** isn't linked, so open it and choose **Continue verification**. The attempt is saved only in your browser until verification succeeds, and other admins see an unlinked account during that time.

"Couldn't verify access" also needs action when it comes from refreshing an account that is already linked. The remedy there is to grant the access again. The account keeps its link while you do so.